**`client.beta.files.upload` in the Python SDK**

`client.beta.files.upload` sends a file to the Files API from Anthropic's Python SDK, and it lives under the client's `beta` namespace. The August 9, 2026 Claude Cookbook guide on cost optimization called it with a `file` tuple of filename, bytes and media type:

```python
from pathlib import Path
import anthropic

client = anthropic.Anthropic()
LEDGER = Path("assets/claims_ledger.csv")
uploaded = client.beta.files.upload(
    file=(LEDGER.name, LEDGER.read_bytes(), "text/csv"),
)
```

The returned object has an `id`. Later requests refer to the file by passing `uploaded.id` as the file ID.